# Troubleshooting Managed Agents sessions with the Anthropic PHP SDK

Several Managed Agents capabilities depend on the installed version of the Anthropic PHP SDK. Check the version first when one of these problems appears.

**A session went idle and the code has no refusal information to read.** Version 0.53.0 (2026-09-30) added a refusal stop reason and `stop_details` to Managed Agents session idle events. Upgrade to 0.53.0 or later, check the idle event's stop reason, and read `stop_details`.

**Session errors lack types for repository problems.** Repository error types joined Managed Agents session errors in the same 0.53.0 release.

**You want to mount a public GitHub repository without a token.** Support for mounting public GitHub repositories in a session with no `authorization_token` arrived in version 0.48.0 (2026-09-10). That change covered public repositories only.

**Auto mode is not available for tool permissions.** Version 0.48.0 added auto mode tool permissions for Managed Agents, so earlier versions do not have it. That release also added the `content_too_large` error code for the web_fetch tool, which error-handling code written before 0.48.0 may not expect.

**A long refresh token does not fit in a vault.** Version 0.47.0 (2026-09-04) raised the Managed Agents vault refresh token limit to 8192 characters. A token longer than 8192 characters is still over that limit.

**One credential covers several workspaces.** Version 0.47.0 added a `workspace_id` request option for multi-workspace credentials. Unrelated to sessions, that release also added Claude Tag category and user breakdowns to usage reports.